**Claude Code cost estimates: `/cost`, the status line and `--max-budget-usd`**

`/cost`, the status line and the `--max-budget-usd` flag all rely on Claude Code's cost estimates. Version 2.1.239 of Claude Code, dated August 21, 2026, changed those estimates to include the premium for US-only inference, a multiplier of 1.1×. The change applied to data-residency workspaces, and it covered all three places together, so the figure behind a `--max-budget-usd` limit carried the premium just as the `/cost` output and the status line did.